# Code review: model selection in a Python Agent SDK app

**Change under review.** The app uses the Agent SDK for Python against the Anthropic API. `SAVED_MODEL_ID` holds a full versioned model ID that was copied in months ago.

```python
options = ClaudeAgentOptions(model=SAVED_MODEL_ID)
```

When a run fails, the app prints the error text followed by "Run /model to fix this."

**Comment 1: the advice is for a different surface.** `There's an issue with the selected model` means that the model name wasn't recognized or the account lacks access to it. `/model` is the fix in the interactive Claude Code CLI, and `--model` or `ANTHROPIC_MODEL` is the fix in non-interactive mode (`-p`). In the Agent SDK the model is set programmatically, which is why the error text there has no hint. Please remove the added sentence.

**Comment 2: handle the structured error.** The SDK reports a structured `model_not_found` error. Handle it, and show users our own retry or model picker.

**Comment 3: use an alias.** On the Anthropic API, an alias such as `sonnet` or `opus` is the recommended replacement for a full versioned ID:

```python
options = ClaudeAgentOptions(model="sonnet")
```

An alias resolves to a default model, and that default can change over time, so the model behind this line may differ later. If this app moves to a third-party provider, the advice reverses, and we should pin a current model version.

**Comment 4: the TypeScript port.** The equivalent setting in the TypeScript Agent SDK is `model` on `Options`, and it needs the same `model_not_found` handling.